**I assumed delegation was a free saving: the frontier model plans, cheaper models execute, and quality holds. True for Fable 5.2?**

It wasn't free in Anthropic's internal defect-search benchmark on Claude Managed Agents. Claude Fable 5.2 orchestrating at `high` effort over Claude Sonnet 5.5 subagents scored below Claude Fable 5.2 working alone at every effort level. The mean F1 shortfall was 3.2 points against solo `low`, 4.3 against solo `medium`, and 7.5 against solo `high`. In exchange, the delegated run cost 54%, 56%, and 71% less, respectively. Treat it as a trade of quality for cost. These Claude Fable 5.2 runs date from November 3 to 4, 2026, before its release.